The placeholder user message in a Claude cache pre-warm request, a `max_tokens: 0` call that loads the prompt cache in advance, can be any string with non-whitespace content. A short word such as `"warmup"` works. The model reads the content, but no answer to it is ever produced.

```python
messages=[{"role": "user", "content": "warmup"}]
```

The snippet shows the `messages` argument in the Python SDK.